The Claude Enterprise Analytics API was the subject of a Claude changelog entry dated Nov 20, 2026, titled "Claude Enterprise Analytics API changes session counting." In it, Anthropic announced a change to how the API counts sessions for chats in Chat and Cowork unified and said the change was rolling out gradually. The entry is filed under the Claude product, the Enterprise account type, and the IT and admins department.